**My agent's tool call ran for eight minutes, and the next Claude API request billed far more cache writes than usual. Is that a bug?**

That is expected with prompt caching at the 5-minute cache lifetime. When each request ends with a cache breakpoint, a request in an agent loop normally reads the previous request's prompt from the cache and writes only the rest. Two cases write the whole prompt: the first request of an attempt, and any request that starts more than 5 minutes after the one before it. An eight-minute tool run triggers the second case.

Anthropic priced its elapsed-time experiments, which showed agents a running clock, under these same rules. It used Claude Opus 5.5's public list prices and counted model tokens only, with no charges for the test harness's tools.